**Bad prompt shipped on my Managed Agents agent. Do I revert the commit and redeploy?**

No deploy is needed. Managed Agents stores the prompt on the server, and each `agents.update` creates a new immutable version while the earlier ones remain available. To roll back, have your callers pass the old version number again when they create sessions. In the Anthropic Python SDK:

```python
session = client.beta.sessions.create(
    agent={"type": "agent", "id": AGENT_ID, "version": 1},
    environment_id=ENV_ID,
)
```

The object form of `agent` pins the session to that exact version. If your callers pass only the ID string (`agent=AGENT_ID`), they get the latest version, which is the one you are trying to leave, so switch them to the pinned form.